**After an oversized-image error on a request with several `fallbacks` models, will I have to shrink the picture again for each model in turn?**

One resize is enough. With server-side fallback (beta header `server-side-fallback-2026-07-01`), an image sent with this setting is tested against all the listed models before anything runs:

```json
"oversized_image": "error"
```

The target size given in the error suits every model on the list, so scale to that size and resend.

Default routing (`"fallbacks": "default"`) treats such images another way. You name no models there, and a model that would resize the image is dropped from the routing.